**Claude Sonnet 5.5 and Claude Sonnet 5.6: allowed fallback IDs**

Claude Sonnet 5.5 has a single permitted fallback model, and Claude Sonnet 5.6 has two. Every one of them is a Sonnet model.

| Requested model | Permitted fallbacks |
| --- | --- |
| Claude Sonnet 5.5 | `claude-sonnet-5` |
| Claude Sonnet 5.6 | `claude-sonnet-5-5`, `claude-sonnet-5` |

The limits govern entries in a Claude API `fallbacks` list and retries that redeem fallback credit. A retry without a credit token isn't bound by them.